**Our network team wants to know what traffic to allow so self-hosted Claude Managed Agents can send alerts. What do I tell them?**

Ask for a direct connection from your Managed Agents server to the SMTP server on port 587. That port is the default, and `mail.port` in the settings file changes it. Don't choose `465`: the server connects only with STARTTLS and doesn't start if that port is set.

The SMTP server has two requirements of its own. It must offer STARTTLS, and it must present a certificate that your Managed Agents server trusts. The certificate can come from your own certificate authority, as long as you configure the Managed Agents server to trust that authority. It must also match the hostname or IP address in `mail.host`.